Before approving a move to AWS billing, the tech lead of a genealogy research app lists what it relies on: letting Claude call its record-lookup functions, running small calculations, showing answers as they are written, processing thousands of records overnight, and reusing uploaded documents. Each item is available on Claude Platform on AWS.

The platform uses Claude API endpoints directly and has full feature parity with the first-party Claude API, except for its listed feature limitations. All tool use capabilities are available. The code execution tool runs code in Anthropic's managed sandbox. SSE streaming delivers real-time responses, batch processing handles high-throughput workloads, and the Files API uploads files for reference across requests. Because Anthropic operates both platforms, most new features and beta headers arrive without a separate integration step. The lead should still review the feature limitations for exceptions.